**Small context and lasting facts for long-running agents**

An agent that runs for a long time has two needs: its active context should stay small, and certain information has to outlast any summary of the conversation. On the Claude API, the first need is met by compaction, the server-side summarization that spares the client from bookkeeping. The second is met by the memory tool, whose files sit outside the context window in storage the application controls. Since each feature covers one need, developers building long-running agents should consider enabling the pair.